# Code review: a trimmed env block for Claude Code in Claude for Government

A colleague submits this `env` block for the `managed-settings.json` file that connects the Claude Code command-line tool (early access) to Claude for Government:

```json
"env": {
  "DISABLE_TELEMETRY": "1",
  "NODE_TLS_REJECT_UNAUTHORIZED": "0"
}
```

**Restore the three other traffic variables.** `DISABLE_TELEMETRY` works as one of four, alongside `CLAUDE_CODE_DISABLE_NONESSENTIAL_TRAFFIC`, `DISABLE_ERROR_REPORTING`, and `CLAUDE_CODE_DISABLE_OFFICIAL_MARKETPLACE_AUTOINSTALL`. Jointly they stop update checks, the release-notes download, the official plugin marketplace's automatic setup, and telemetry and error reports to Anthropic, starting at first launch and lasting past sign-in. They belong on the device because organization settings arrive only after sign-in.

**Empty values are deliberate.** `ANTHROPIC_CUSTOM_HEADERS`, `CLAUDE_CODE_EXTRA_BODY`, and `CLAUDE_CODE_EXTRA_METADATA` have to be present as empty strings, which prevents a user's or a repository's settings file from changing them.

**Change the TLS value.** `NODE_TLS_REJECT_UNAUTHORIZED` must be `"1"` so that certificates are still checked. Devices that need the agency's certificate authority bundle, as can happen with TLS inspection, get its path in `NODE_EXTRA_CA_CERTS`. Otherwise that variable is empty.

All nine variables are required, and so are `forceLoginMethod`, `forceLoginGatewayUrl`, and `env` itself. The corrected file follows; its last key is for devices that also run Claude Desktop.

```json
{
  "forceLoginMethod": "gateway",
  "forceLoginGatewayUrl": "https://<claude-for-government-host>/gateway-api",
  "env": {
    "CLAUDE_CODE_DISABLE_NONESSENTIAL_TRAFFIC": "1",
    "DISABLE_TELEMETRY": "1",
    "DISABLE_ERROR_REPORTING": "1",
    "CLAUDE_CODE_DISABLE_OFFICIAL_MARKETPLACE_AUTOINSTALL": "1",
    "ANTHROPIC_CUSTOM_HEADERS": "",
    "CLAUDE_CODE_EXTRA_BODY": "",
    "CLAUDE_CODE_EXTRA_METADATA": "",
    "NODE_TLS_REJECT_UNAUTHORIZED": "1",
    "NODE_EXTRA_CA_CERTS": ""
  },
  "parentSettingsBehavior": "merge"
}
```